`/hooks` is the command that opens the hooks browser in Claude Code. Type it at the Claude Code prompt to verify a hook, meaning a user-defined shell command that you added to a settings file. The new hook is listed under its event name, so a desktop notification hook shows up under `Notification`. Press `Esc` to go back to the CLI.